**Organization sync: repository and source restrictions**

Organization sync, the Team and Enterprise feature that distributes a Claude Code plugin marketplace from Organization settings on claude.ai, accepts fewer repositories than `/plugin marketplace add` does. On github.com and gitlab.com, the marketplace repository has to be private or internal. The sync also takes only some of the plugin source types that a marketplace entry can declare. A marketplace that users add successfully with the command may therefore still fall short of what organization sync requires.